Every month, an analyst asks Claude to run her firm's valuation method and then retypes the answers into a spreadsheet for the partners. She wants the finished workbook to come out of the same call.

Skills can be combined in one request. Her method, uploaded as a custom skill (a self-made expertise package), supplies the modeling, and Anthropic's pre-built `xlsx` skill supplies the Excel file. The Claude Cookbook notebook "Building custom Skills for Claude" (October 15, 2025) lists both in the `container` parameter of the Python call `client.beta.messages.create(...)`:

```python
container={
    "skills": [
        {"type": "custom", "skill_id": modeling_skill_id, "version": "latest"},
        {"type": "anthropic", "skill_id": "xlsx", "version": "latest"},
    ]
}
```

The `custom` entry uses the ID returned when her skill was uploaded, and the `anthropic` entry uses the name `xlsx`. That notebook request also includes the code execution tool and three beta flags: `code-execution-2025-08-25`, `files-api-2025-04-14` and `skills-2025-10-02`.